Knowing that a Claude API call ended in a refusal is only part of the picture, since a developer may also want the kind of refusal and an account of it. The response supplies both in structured form. With the Anthropic PHP SDK, a message whose `stopReason` equals `'refusal'` carries a `category` and an `explanation`, and the object holding the pair is named `stopDetails`.

```php
if ($message->stopReason === 'refusal' && $message->stopDetails !== null) {
    echo $message->stopDetails->explanation . "\n";
    echo $message->stopDetails->category . "\n";
}
```